Sign-in to Claude Desktop fails at a manufacturing company, and the identity team's logs show their authorization server rejecting `offline_access` as an unknown scope. Dmitri, who wrote the configuration, never typed that scope.

The app added it. In Claude Desktop on 3P, the `inferenceIdpOidc` identity-provider object (since version 2.7032.0) has a boolean attribute, `appendOfflineAccess`, that defaults to true. In access-token mode, where `bearerTokenType` is `access_token`, it adds `offline_access` to the scopes so the identity provider returns a refresh token for silent refresh.

Dmitri's case is the only one in which the attribute should be turned off. He sets it to false and then adds the server's own refresh-token scope to the space-separated `scopes` string.

```json
{
  "bearerTokenType": "access_token",
  "appendOfflineAccess": false
}
```

With a server that accepts `offline_access`, the attribute stays on.